**Decision Guide: How a Builder Appears in Claude Marketplace**

Claude Marketplace, which Anthropic announced as available in its claude.com changelog, is a single place that holds connectors and plugins, Claude-powered agents and products, and service partners. Anyone who builds on Claude has three routes into it, and each route matches one of those categories. The right route depends on what the builder offers.

**If you have a connector or plugin:** you can list it. Anthropic describes this route as listing a connector or plugin built on MCP and Agent Skills. A listing of this kind joins the category where customers choose from more than 2,000 connectors and plugins, according to Anthropic's announcement.

**If you have a product powered by Claude:** you can apply to list it. Anthropic's wording for this route is "apply to list a Claude-powered product," so it begins with an application.

**If you want to appear as a service partner:** you can join the Claude Partner Network. Joining that network is the route Anthropic gives for showing up among the service partners in Claude Marketplace.

The action differs in each case. A connector or plugin built on MCP and Agent Skills is listed, a Claude-powered product goes through an application to be listed, and a service partner joins the Claude Partner Network.